# A tour of the code-modernization progress pane, top to bottom

With Claude Code's function hooks enabled, the code-modernization plugin draws a live pane beside the transcript. Its parts appear in this order:

1. The system and the way it is being modernized.
2. The steps done.
3. What the code is made of and how much of it is done.
4. The map.
5. The phases of the plan.
6. The modules built so far.
7. The **Next** command with its buttons.
8. What needs attention.
9. **Session**, which shows what Claude is doing right now.

**At the map**, each module is one tile whose size reflects its lines of code. Tiles are grouped by business area, or by directory if no map has been made yet. Colour tells how far a module has come, and a legend below names the colours in use. A tile glows for a few seconds when Claude or one of its agents touches it: blue for a read, yellow for a write. A fan-out of agents can therefore be watched as it moves across the system.

**At the module list**, each built module gets one chip, plus one mark on its tile, once `/code-modernization:modernize-verify` has run. The verdict is `PROVEN`, `PARTLY PROVEN` or `NOT PROVEN`, taken from `analysis/<system>/VERIFICATION.json`, and the last two give their first reason in a single line. A same-stack uplift has one verdict covering the whole upgrade.

**At Next**, one command appears with its reason. **put in prompt** types it into the prompt box without running it, leaving Enter to a person. An unstarted workspace points to `/code-modernization:modernize <name>`, which asks what the user wants and gives the first step, and an unsigned brief turns the button into **sign the brief**.